An internal tools team at a hospital supplier is building a dashboard with one row per Slack channel, showing how Claude is configured there. They wonder which columns to create, and whether some channels will come back with fields missing.

The Claude Tag API (beta, for Claude Enterprise organizations only) has a fixed set of six settings: `enabled`, `instructions`, `model`, `environment_id`, `guest_policy` and `reply_mode`. A response always holds all six, so the dashboard can use six columns without checking whether each key exists.

Requests are looser. Every one of the six is optional, so an edit form on the dashboard can send only what the user touched. Changing just the model through Update Slack Channel takes a body like this:

```json
{"settings": {"model": "opus"}}
```

The response to that request still lists all six settings.